**Q: Second of four browser calls blew up. For calls three and four, can I write my own "skipped" message?**

Use the fixed wording. Claude's browser use tool (`browser_toolset_20260801`) has a halt rule for turns with several calls: stop at the first failure. In your case the results look like this:

- Call one keeps its normal result.
- Call two gets `is_error: true` and a text description of the failure, in your own words.
- Calls three and four aren't run. Each is answered with `is_error: true` and the exact text `Not executed: an earlier action in this turn failed.`

All four results still go back. In Python, a `failed` flag set on the first exception is enough to switch the remaining blocks to that text.